A clean run in staging does not certify a Claude harness for the production account. The same traffic, sent later or transferred to another organization or cloud account, can meet the preserved-thinking 400 that never appeared before, if the harness edits history ahead of replayed thinking blocks. No error today does not mean none tomorrow. This caution applies to requests that leave `prefix_mismatch_behavior` unset, so the harness's edits should be fixed or the field given a value.